The Productivity plugin for Claude Cowork is a bundle of skills for inbox sweeps, daily rundowns, meeting prep and decision logs. It ships with `/start` and other personal-planning skills, which come already structured to walk a calendar and gather context for each event. These skills are meant as a starting point. Where an admin manages plugins, the Productivity plugin may not be available yet.